# Decision guide: interface options added in Claude Code 2.1.330

Claude Code 2.1.330 (November 20, 2026) added three VS Code settings, two VS Code commands and a chart feature. Find your situation below and use the matching option.

| What you want | What to use | Where |
|---|---|---|
| Pressing Escape should not stop Claude | Turn off `claudeCode.escapeStopsClaude` | VS Code setting |
| Your message should scroll away and not stay pinned | `claudeCode.pinPrompt` | VS Code setting |
| Control over when the context indicator shows | `claudeCode.contextUsageThreshold` | VS Code setting |
| A fork of the conversation after its last reply | `/fork` | VS Code command |
| A view of running workflows | `/workflows`, which opens the agent map | VS Code command |
| No automatic charts | Turn them off in `/config` | Claude Code |

For the Escape case, the entry in your VS Code settings looks like this:

```json
{
  "claudeCode.escapeStopsClaude": false
}
```

The two commands answer different needs. Choose `/fork` when you want to try a second direction from where the conversation currently ends. Choose `/workflows` when you want to see which workflows are in progress.

The chart row refers to easel, a built-in mod that arrived in the same release. It draws a chart when you ask for one, and it also draws charts under MCP metrics results. Check two conditions before expecting it. The plan must be Pro or Max, or Team or Enterprise where it is available, and the operating system must be macOS or Linux.